Three to ten related edits per script is the batch size recommended for redlining a Word document. Keeping groups that small lets an error be traced to a limited set of changes, lets work move forward step by step, and still stays efficient. Claude is told to group tracked changes this way, writing one script for each batch, by the docx skill that accompanies the resume-generator demo in Anthropic's claude-agent-sdk-demos repository on GitHub.